The `tres-erp-rule-suggestions` skill of the TRES Finance plugin notes that gain and loss can be one account. According to the skill, users may prefer a single combined Realized Gain/Loss account, typically of type `other_expense`, rather than separate gain and loss accounts. Because this is a matter of the user's preference, the skill tells Claude to always ask about it during gap analysis when working out ERP rules on Tres Finance.